Next Tuesday, the one person with admin rights on both of a fitness coaching company's Claude organizations returns from leave and will connect them. An eager teammate offers to do paperwork early from the staff side: look around the portal, accept the terms, and ask Anthropic to stop retaining data.

All three should wait. The company serves Claude to gyms and wants Enterprise Frontier Safeguards (EFS), a Claude Platform beta, for its internal organization, the separate one for employee use. Until that organization is linked to the one carrying customers' traffic:

- Don't use it to open the Verification Portal (https://portal.anthropic.com).
- Don't use it to accept terms.
- Don't request zero data retention (ZDR) for it.

Any one of these actions can block the link. Linking starts in the portal from the organization that carries customers' traffic.